**Turning on Tool inputs for a Cowork session that's already open**

*Q: New to admin work. I ticked Tool inputs under Content capture today. Will the Cowork cloud session I opened this morning start sending tool arguments to our OpenTelemetry collector?*

No. If a **Content capture** checkbox was clear when a chat or Cowork cloud session started, that chat or session won't gain the content. Start a new chat or session to get it. These checkboxes, in **Organization settings > Data and privacy** under **Monitoring**, decide what content exported events include beyond metadata.

For Cowork sessions on a user's computer, those that already started can keep the selection they started with, so a new session is the way to pick up your saved selection there as well.